Whenever a solar installer's proposal draft fell short in review, the developer's code sent the agent a follow-up saying "please try again." That message was never needed.

The proposals are produced as outcomes in Claude Managed Agents (beta, `managed-agents-2026-04-01`). An outcome pairs a task with a rubric, and a separate grader scores each iteration and passes the per-criterion gaps back to the agent. When a `span.outcome_evaluation_end` event carries `result: "needs_revision"`, the agent starts its next iteration without any prompt. Of the five results, this is the one that keeps the grade-and-revise loop going, so the client simply keeps listening.

```python
def on_evaluation_end(event: dict) -> str:
    if event["result"] == "needs_revision":
        return "still working"  # send nothing; the agent iterates again
    return "outcome reached a terminal result"
```

The Python function above expects the event as a parsed dict.